Anthropic's legal and finance teams are the company's own examples of non-coders building with Claude. By Anthropic's report, the legal team worked with Claude on a Slack-based legal review tool that automatically draws redlines from the team's own playbook. Marketing reviews dropped from three days to 24 hours, and easy fixes are made before a lawyer reviews the draft. The finance team converted a long business update document for executives into an interactive page, which the whole team now updates together with Claude. Neither team writes code.